The Skilljar import banner in Claude Academy appears only when course activity exists under the email of the signed-in Claude account. Activity from anthropic.skilljar.com can take up to two days to show up. If the emails match and the option is still missing from both Your learning and Settings after those two days, and the learner hasn't already imported, the next step is the support messenger in the corner of the page.